`family.md` is the template that the Claude for Law School Clinics plugin, in Anthropic's claude-for-legal repository, lists for intake in the family practice area. It belongs to the `/client-intake` skill, alongside the templates for other practice areas. Five topics are given for it: relationship, children, safety, existing orders and timeline.